`tres-upload-tx-header-validation` is a skill in the TRES Finance plugin for Claude Code, kept in the `tres-finance-plugin` folder of the anthropics/claude-plugins-community GitHub repository. The plugin covers blockchain accounting workflows, ledger management and transaction analysis. This particular skill supplies the exact column header names that the TRES Finance bulk transaction CSV upload requires in the header row of the file.